A chess coaching app splits its system prompt into four blocks: tone, notation, opening theory and endgame drills. Only the fourth is marked for reuse. After the developer updates the drills, the next Claude Messages API call reuses nothing, not even the three untouched blocks.

That result follows from how Claude prompt caching writes. A block marked with `cache_control` (a breakpoint) produces exactly one cache entry, which is a hash of the whole prefix ending at that block. No entries are written for earlier positions. The hash is cumulative, so changing the marked block or any block before it yields a different hash on the next request.

If the drills are edited often, the developer can add `"cache_control": { "type": "ephemeral" }` to block 3 as well. Requests then also write an entry covering blocks 1 through 3, which later drill edits leave unchanged. A prompt may have up to 4 breakpoints.